**Concurrency versus rate in MCP Inspector load tests**

What's the difference between `--load-concurrency` and `--load-rate`? They sound like the same knob to me.

They limit different things. `--load-concurrency <n>` caps how many calls can be in flight at the same moment, and it defaults to `10`. `--load-rate <n>` caps how many calls are started per second. That rate is counted across all workers together, the starts are spaced evenly, and the default is unlimited. So an MCP Inspector run with neither flag keeps at most 10 calls in flight with no per-second ceiling, while adding `--load-rate 50` holds it to no more than 50 new calls each second.